**Decision guide: matching agentic coding problems to remedies**

Anthropic's article "How to scale agentic coding across your engineering organization" says several predictable issues emerge during rollouts of agentic tools such as Claude Code. Each situation below points to its recommendation.

**If a new user gave the tool a very broad task with little context,** turn to test-driven development. Begin with tests that define required functionality, edge cases and error handling, then write only enough code to pass a single test at a time.

**If the scope keeps growing,** introduce each new requirement through tests before implementing it. Issue narrow commands, for example "write tests for user registration" and afterward "implement the registration logic to pass these tests". Run tests and review changes after every step. Claude Code can help analyze the results, but expansion waits until what exists is working.

**If the bug report says only "this isn't working,"** supply the full error message, stack trace and triggering action. Add the operating system, language versions, framework details and dependencies, plus the related code, configuration or data. State what was expected and what actually happened.

**If the problem is in the user interface,** take a screenshot and describe the fault exactly. Anthropic's example prefers "the login button extends 20 pixels beyond the container border on mobile screens" to "the button looks weird."

**If an architectural decision has changed or a new pattern has appeared,** update CLAUDE.md, the file that documents the repository's conventions and project-specific behaviors. Anthropic advises treating it like documentation and submitting such updates in pull requests alongside the code changes.